**Open Questions in the Modernization Brief**

Open Questions is section 7 of the Modernization Brief, the plan document written by the `/code-modernization:modernize-brief` command of the code-modernization plugin for Claude Code. It lists everything that needs a human decision before Phase 1, the first phase of the plan. Each item is written as a checkbox that the approver ticks. Business rules that a reviewer marked `wrong` or `discuss` in `RULE_REVIEWS.json` or `RULE_REVIEWS.md` are listed there with the reviewer's note.